**What happens when access to a Claude Design preview is removed**

A colleague who is removed from a Claude Design preview's sharing permissions is locked out immediately. The lockout is prompt because permission gets verified again on each opening of the preview. What Claude verifies is a short-lived pass showing that the viewer is allowed in, compared against the current sharing permissions. These passes are known as signed tokens.